A team that wants agent observability inside its existing monitoring stack can export it through OpenTelemetry. The same toolkit gives the agent a real filesystem as its workspace and persists session state either on local storage or externally. These pieces cover many of the elements of production infrastructure that Anthropic says agents need, and Claude Code's machinery supplies them to agents built with the Claude Agent SDK.